# Static key or Workload Identity Federation: authenticating scan-plugins

The `scan-plugins` GitHub Action, published in `anthropics/claude-plugins-community`, sends changed external marketplace plugins to Claude for review and therefore needs Anthropic API authentication. It accepts two methods, and a workflow should configure only one.

| | Static key | Workload Identity Federation (WIF) |
|---|---|---|
| Main input | `anthropic-api-key` | `anthropic-federation-rule-id` (`fdrl_...`) |
| Other required inputs | None | `anthropic-organization-id` (org UUID), `anthropic-service-account-id` (`svac_...`) |
| Credential | A stored key, such as `${{ secrets.ANTHROPIC_API_KEY }}` | A GitHub OIDC token that the action mints and exchanges |
| `id-token: write` on the calling job | Not needed | Required |

With WIF there is no static key. Setting the rule ID tells the action to mint a GitHub OIDC token and exchange it, and the organization and service account inputs become mandatory at that point:

```yaml
      - uses: anthropics/claude-plugins-community/.github/actions/scan-plugins@<PINNED-SHA>
        with:
          anthropic-federation-rule-id: fdrl_...
          anthropic-organization-id: <org-uuid>
          anthropic-service-account-id: svac_...
```

The example workflow in the README, `.github/workflows/scan-plugins.yml`, accommodates both methods. Its job grants `contents: read` and `id-token: write`, with a comment marking the second permission as needed only for WIF. The rest of the workflow is the same in both cases: a `pull_request` trigger on `.claude-plugin/**`, an `ubuntu-latest` runner, and `actions/checkout@v4` with `fetch-depth: 0`.

A third state is having no credentials at all. If both `anthropic-api-key` and `anthropic-federation-rule-id` are empty, the action skips the Claude review as a graceful no-op. The README notes that this lets an organization add the workflow everywhere and roll authentication out incrementally.